**`claude --safe-mode` as a fallback diagnostic**

The `--safe-mode` flag starts a Claude Code session with your customizations disabled, such as CLAUDE.md, skills, MCP servers, and hooks.

```bash
claude --safe-mode
```

It is the way to check whether those customizations are triggering automatic model fallback, in which Claude Code re-runs a request on another model after a safety classifier flags it. Safe mode does not remove all workspace context: git status and directory names are still included in the request.